**From one Claude tool call to the tool runner, in standalone steps**

Writing an agentic loop by hand before adopting the SDK's tool runner abstraction shows what that abstraction replaces. Claude Platform teaches this path through a calendar agent built in five stages, called rings, that begin with one tool call. No stage needs code from an earlier stage in order to run, although each one introduces a single new idea on top of its predecessor. This guided sequence, which runs from a lone tool call to a production-ready agentic loop, is the tutorial "Build a tool-using agent."